A property-management tool uses Claude to sort maintenance requests for 300 landlords. The feature runs on Claude Platform and is classified as a non-promptable offering. To add enterprise safeguards, a developer has written a loop that registers one identity per landlord.

Far fewer are needed. For a non-promptable offering with Enterprise Frontier Safeguards (EFS) on Claude Platform, one user profile marked as non-promptable can cover all of the offering's end customers (the company's own customers) except those who must be eligible. That exception means end customers who store their own safety data and review their own Safety Cases. Each of them needs a separate user profile.

If two of the landlords fall under the exception, three user profiles are enough: one shared profile marked as non-promptable for 298 landlords, and one each for the other two. A restriction or ban on the shared profile affects every landlord it covers.